**Special procedure for creating agents when self-hosting?**

*I know how to create an agent on hosted Managed Agents. Anything new to learn for a self-hosted server?*

No new procedure. On a self-hosted Claude Managed Agents server you create the agent as you would on the hosted service, with your client pointed at the server. The SDK and the `ant` CLI get there through `ANTHROPIC_BASE_URL` and `ANTHROPIC_API_KEY`, the latter holding your server API key.

Two things deserve attention. If you send raw HTTP requests, edit the URL yourself: put `$ANTHROPIC_BASE_URL` wherever it says `https://api.anthropic.com`. Also, your server may refuse the model that you pick for the agent. Once the agent exists, keep its ID, which looks like `agent_011CYm1BLqPXpQRk5khsSXrs`, because starting a session requires it.